**`Input` props that form the field's line in a Claude Code mod**

`Input` is the text field element a Claude Code mod (an interface-drawing plugin) can place in a pane. Four props build its line. `label` is the text before the field, and the terminal draws `: ` after it. `placeholder` is dim text shown while the field is empty. `value` is the text the field starts with. `submitLabel` is the word after `⏎` that says what Enter does.

```javascript
Input({
  key: 'new-note',
  label: 'Note',
  placeholder: 'Type a note and press Enter',
  value: '',
  submitLabel: 'add',
})
```

These JavaScript props draw `Note: Type a note and press Enter ⏎ add`.